Different patch failures are caught by different checks. Ineffective patches show up when the original proof of concept is rerun and fails to stop working. Broken or over-restrictive ones surface when the original test suite no longer passes. Incomplete ones are exposed by a fresh vulnerability-discovery agent's adversarial check. Ahead of all three sits the cheapest test, that the patch compiles and the new tests pass. Ordered as build, try to reproduce, check for regressions and re-attack, they form the ladder of checks in "Using LLMs to secure source code" by Anthropic.